**Pretty columns versus parseable records**

Dmitri, a systems administrator, has a status script that lines up its results with spaces so they look tidy on screen. Now that it belongs to a skill, he also wants to pipe the results into other commands, and splitting the columns is fragile:

```
NAME          STATUS    CREATED
my-service    running   2025-01-15
```

Scripts in Agent Skills should prefer structured formats (JSON, CSV or TSV) over free-form text. Whitespace-aligned output is hard to parse programmatically, whereas delimited output has unambiguous field boundaries:

```
{"name": "my-service", "status": "running", "created": "2025-01-15"}
```

Both the agent and standard tools such as `jq`, `cut` and `awk` can consume structured formats. Once Dmitri switches to one of them, his script becomes composable in pipelines as well as readable by the agent that runs it.